**A short glossary of CMEK objects and verbs on Claude**

These terms describe customer-managed encryption keys (CMEK), the feature that lets a customer protect Claude data with its own key.

**Key.** The encryption key itself. It stays in the customer's key management service (KMS), and Anthropic keeps no copy.

**Record.** The entry Claude stores to point at the key. The record and the key are deleted through separate actions with separate results.

**Not attached.** The starting state of a key, before a workspace (Claude Platform) or an organization (Claude Enterprise) takes it on.

**In use.** The state a key enters when it is attached, in which Claude reads and writes the customer's data. A key never returns to Not attached, because an attached key can't be removed or replaced.

**Rotate.** To change the key material within the same key. The customer does this in the KMS on whatever schedule it likes, and Claude needs no update. Earlier key versions should stay enabled afterward.

**Delete, schedule for deletion, destroy.** Three KMS operations with one consequence. Whether the customer deletes the key, schedules it for deletion, or destroys its key material, Anthropic can't recover the data the key protects.

**Delete encryption key.** The Claude Console control that removes the record. It works only while no workspace uses the key, and an archived workspace still counts as using it. A deleted record can't be brought back.

The pair to keep apart is *delete* and **Delete encryption key**. The first acts on the key in the KMS, and the second acts on Claude's pointer to that key.